Owning the bucket doesn't unlock everything inside it. A customer in Anthropic's Enterprise Frontier Safeguards beta can read prompts and responses through Transcripts, the readable copies. The same customer can't read the other form of that content, which also includes model reasoning. That form is encrypted in Anthropic's format and exists for automated safety monitoring. Its name is Sealed Safety Data.